**Q: People on our third-party Claude Desktop deployment keep adding plugin marketplaces they found themselves and uploading their own plugins. Can we stop that? And will updating change anything if we leave the configuration alone?**

Two keys cover it, both added for third-party (3P) deployments in Claude Desktop v1.37937.0 on 2026-08-25. `userPluginMarketplacesEnabled` decides whether members can add their own plugin marketplaces, and `userPluginUploadsEnabled` decides whether they can upload their own plugins. Turning one off has two effects: the matching add option is hidden, and any add is refused.

As for your second question, unset keys change nothing. Members lose these abilities only when you explicitly turn the keys off.